`retries_exhausted`, the Claude Managed Agents (beta) stop reason for an agent turn that failed on an error, is not always the session's final state. If a workflow run (an execution of an agent-written program that runs many agents) ended and the agent has not yet read its result, the server starts a new turn with no input from you. The session returns to `running`, so wait for the next idle.